"Which port do you actually need open?" asks the network administrator at a regional theater, whose firewall denies outbound traffic unless a rule names it. The developer asking for the change is connecting a seating-chart assistant to an internal ticketing server, and the link never comes up.

That link is an MCP tunnel on Claude Platform, which is in research preview. Its cloudflared component connects outward to the tunnel edge, so the answer for the administrator is outbound TCP/UDP on port 7844 to that edge. A firewall blocking port 7844 is a common reason a tunnel won't connect, and the rule should cover both TCP and UDP.

If the tunnel stays down once the rule is in place, the cloudflared logs are the first thing to read. The other common cause is a `TUNNEL_TOKEN` that is missing, expired, or copied incorrectly.